**Q: Is the relationships part of the S&P Global banking tear sheet just a list of company names?**

A: No, bare names are not enough. In the IB/M&A version of S&P Global's tear-sheet skill, Key Business Relationships draws on S&P Capital IQ relationship data in four groups: Customers (top 3-5 named clients), Suppliers (key vendors and technology providers), Partners (strategic alliances, distribution, JVs) and Competitors. Every entry carries the relationship type plus a parenthetical descriptor of its nature, as in "AWS — cloud infrastructure (primary hosting provider)" or "JPMorgan — customer (enterprise analytics platform)". The skill's reference explains that a name alone without context isn't useful. It also calls this part strategically valuable and claims that most competing tear sheets lack it.